`forceRemoteSettingsRefresh` is a managed-only Claude Code key for fail-closed enforcement. When it is `true`, a session that fetches server-managed settings waits for a fresh fetch at startup and exits if that fetch fails. Claude Code reads the key only from a managed source, never from user or project settings files.

```json
{
  "forceRemoteSettingsRefresh": true
}
```